Jamal's script prints one row per test of his Claude Code plugin, showing how much the plugin improved each result. It crashes with a missing-key error on some rows.

The per-case fields in the JSON result of `claude plugin eval` (Claude Code v2.1.269 or later) explain the crash. A case can run in two arms, one with the plugin and one without it. `cases[].name` is the case name, and `cases[].aggregates.score` is the mean with-arm run score for that case. `cases[].aggregates.delta` is the with-arm score minus the without-arm score, and it is omitted when the case ran one arm, as with `--ablation none`, or when the arms aren't comparable.

Jamal's Python script should treat `delta` as optional:

```python
import json

result = json.load(open("results.json"))
for case in result["cases"]:
    agg = case["aggregates"]
    print(case["name"], agg["score"], agg.get("delta", "n/a"))
```